**Evaluating scANVI predictions**

The evaluation step of the scvi-tools skill's label transfer workflow, in Anthropic's bio-research plugin, checks scANVI's predicted cell types in three ways. It reports the mean prediction score, where the score is each cell's highest prediction probability. It counts cells that score below 0.5 as low confidence. It also draws a UMAP with scanpy (`sc`), colored by predicted cell type and by prediction score.

```python
print(f"Mean prediction confidence: {adata_query.obs['prediction_score'].mean():.3f}")
low_conf = adata_query.obs['prediction_score'] < 0.5

sc.pp.neighbors(adata_query, use_rep="X_scANVI")
sc.tl.umap(adata_query)
sc.pl.umap(adata_query, color=['predicted_cell_type', 'prediction_score'])
```